**`statusline.ps1`: a PowerShell status line script for Claude Code**

This `statusline.ps1` script for Claude Code on Windows parses the JSON session data that arrives on stdin with `ConvertFrom-Json`, reads three fields from it, and prints one line with `Write-Host`. Claude Code shows that line in the status line at the bottom of the interface. `Split-Path $cwd -Leaf` yields the folder name, and the context percentage is printed only when `$used` has a value.

```powershell
$input_json = $input | Out-String | ConvertFrom-Json
$cwd = $input_json.cwd
$model = $input_json.model.display_name
$used = $input_json.context_window.used_percentage
$dirname = Split-Path $cwd -Leaf

if ($used) {
    Write-Host "$dirname [$model] ctx: $used%"
} else {
    Write-Host "$dirname [$model]"
}
```